**Q: We want web search in Claude for Word turned off only on documents with certain sensitivity labels. `disabled_features` seems to work per user, not per file. Is there another way?**

Yes. In the Claude for M365 add-ins, `disabled_features` applies org-wide or per user, and document-scoped control comes from the `access_policies` key. Use it to disable a feature only on files carrying certain sensitivity labels. An `access_policies` statement without a resource behaves exactly like `disabled_features`.

Two setup wizard commands document both keys in full:

```text
/claude-for-msft-365-install:manifest
/claude-for-msft-365-install:access-policies
```

When you write label-based statements, identify each label with `mip_label_guid` rather than `mip_label_name`, and list the ID of every sublabel you want covered.